**Q: Our script labels a rule deletion "direct delete" whenever `deleted_with_profile` and `cascade_trigger_credential_id` are both unset. Safe assumption?**

It isn't, because two causes produce that combination. In the Claude Compliance API (`GET /v1/compliance/activities`), a `ccr_agent_proxy_rule_deleted` activity with both fields unset comes from either a direct DeleteAgentProxyRule call or a provisioning-link reject (RejectAgentProxyProvisionedCredential). A reject happens when an organization owner turns down a credential that a teammate submitted through an agent proxy provisioning link, which deletes the credential and its disabled rule.

You can separate the two. The reject case also emits CcrAgentProxyProvisioningCredentialRejected (type `ccr_agent_proxy_provisioning_credential_rejected`) with the same `rule_id` in the same batch. Have the script look for that companion activity, and label the deletion as direct only when no rejection shares the `rule_id`.